**Q: Getting 400 `tenant_restriction_header_invalid` from Claude for Government. One header, short list. Causes?**

Look at the value your proxy writes into `Anthropic-Allowed-Tenant-Ids`, the allowlist of permitted tenants. Claude for Government returns that error when the header is present but empty, when it holds only whitespace or commas, or when any single entry is not a valid tenant ID. One bad entry is enough to reject the request. A valid ID is `umb_` plus a lowercase UUID with dashes; the prefix is optional, and an uppercase or mixed-case UUID is invalid. A well-formed value looks like this:

```text
Anthropic-Allowed-Tenant-Ids: umb_00000000-0000-4000-8000-000000000000
```